Assuming that any date would do, a contractor building a reporting job for a chain of fitness clubs filled the version header with the day the job runs. Every call for Claude activity records now comes back as a 400, whichever path he tries.

The Claude Compliance API, whose endpoints live under `/v1/compliance/*`, checks the `anthropic-version` header against the available API versions. A value that isn't one of them produces a 400 `invalid_request_error` on every endpoint, and so does an empty value. Trying a different endpoint therefore changes nothing.

The fix is to stop computing the value and hard-code an available version such as `2026-10-21`:

```bash
curl --fail-with-body -sS \
  "https://api.anthropic.com/v1/compliance/activities?limit=1" \
  -H "x-api-key: $ANTHROPIC_COMPLIANCE_ACCESS_KEY" \
  -H "anthropic-version: 2026-10-21"
```